A LIMITED DATA flag in the footer of a litigation-legal practice profile means that fewer than ten seed documents were shared during setup. The plugin's skills keep working in that state, though with weaker patterns to match on they produce thinner outputs. Avoiding the flag means reaching the goal of ten to twenty documents, drawn from material such as a sample risk memo, exemplar demand letters, litigation hold templates, reserve memos and prior board memos. The threshold is set by the In-house path of the `/cold-start-interview` skill in anthropics/claude-for-legal.